**Checking what was kept from a long paste**

Lena, a research librarian, pasted several pages of text from another AI provider into Claude and submitted it. She now wants to know what became of it. Her university's Enterprise organization is one of the small number still on Claude's legacy memory experience, which shows a **Generate memory from chat history** setting in the updated Settings layout.

In the legacy memory import, once the text is submitted with "Add to memory," Claude extracts key information and stores it as individual memory edits. Lena can review those edits by clicking "Manage edits." The review is useful for two reasons: memory imports are experimental and Claude may not always incorporate them successfully, and Claude may not retain imported personal details that are unrelated to work.